The command below adds a document processing MCP (Model Context Protocol) server to Claude Code:

```bash
claude mcp add documents uv run main.py
```

Here `claude mcp add` performs the registration, `documents` is the name given to the server, and the remaining words, `uv run main.py`, are the command that starts it. The line follows the general pattern `claude mcp add [server-name] [command-to-start-server]`.